This Python request to the Claude API is charged for some tokens that appear nowhere in the code:

```python
client = anthropic.Anthropic()
response = client.messages.create(
    model="claude-opus-5-6",
    max_tokens=4096,
    tools=[{"type": "web_search_20260209", "name": "web_search"}],
    messages=[{"role": "user", "content": "What is the latest on the Mars rover?"}],
)
```

Because `tools` is present, the API automatically includes a special system prompt that enables tool use. On Claude Opus 5.6 with the default `tool_choice` of `auto`, it amounts to 285 tokens, added to the usual input and output tokens in the total cost. The figure varies by model and by `tool_choice`.